Halfway through dinner service, a restaurant runs out of salmon. The developer of its ordering assistant has been pasting "do not offer salmon" at the top of every later guest message to keep the rule alive.

Claude Managed Agents (beta) has an event for operator context of this kind: `system.message`. It appends privileged system-level context that applies to the accompanying turn and all subsequent turns. The rule is sent once and stays apart from the guest's `user.message` content.

Only some models accept this event. When the primary model is unsupported, the API rejects it with `model_does_not_support_mid_conversation_system`. The developer should confirm that the agent's primary model accepts `system.message` before relying on it and handle that rejection in code, so the kitchen never assumes a rule took effect when it was refused.